**Can I kick off a Cowork job from my phone and have it edit the spreadsheets on my laptop?**

No, not from the phone. Claude Cowork, Anthropic's way of delegating work to Claude, runs in three places: the Claude desktop app, the web, and the Claude mobile app. Only the desktop app lets Claude work directly with files stored on your computer. A task you start on the web or on your phone can still use your connectors, which are the links to apps such as your email or cloud storage, but it cannot see your local folders. So if the spreadsheets sit on your laptop's drive, open the Claude desktop app on that laptop and start the task there.